# Access request: IAM setup for a sandbox worker on Claude Platform on AWS

**To:** cloud platform team
**About:** Claude Managed Agents (beta), self-hosted sandboxes

We use Managed Agents through Claude Platform on AWS and plan to run an environment worker. This is the process on our infrastructure that claims sessions from a `self_hosted` environment's queue and runs the agent's tool calls. It needs an AWS identity with the permissions below.

**Why we can't issue the credential ourselves**

With the Claude API, a worker authenticates to its queue using an environment key generated in the Claude Console. Those keys don't work on Claude Platform on AWS, nor on Claude Models on Google Cloud (Anthropic managed). On both, the worker has to present the cloud platform's own credentials. On AWS it has two ways to authenticate: AWS IAM (SigV4), or an API key generated in the AWS Console. We have chosen IAM.

**What to configure on the IAM principal the worker runs as**

1. Attach the managed policy `AnthropicSelfHostedEnvironmentAccess`.
2. Write a policy of our own that grants two AWS Security Token Service (AWS STS) actions:
   - `sts:GetWebIdentityToken`
   - `sts:TagGetWebIdentityToken`

Please complete both items. The principal needs the two STS actions in addition to the managed policy, and they have to be granted in our own policy.

**A related need for developers**

The calls engineers make from their own machines, such as creating sessions or reading queue stats, are affected too. On this platform they use AWS platform credentials in place of a Claude API key, so anyone testing the environment needs those credentials before starting.